**Operator's handbook entry: editing a running three-agent session (Claude Managed Agents, beta)**

**The system.** A vendor-research workflow splits reading from acting inside one multiagent session. The lead is the agent the session runs, and it gives out tasks. The fetcher reads the web. The writer changes files or records, here through an MCP server.

**Request: block a domain for all three agents.** A session tools update can do this. New `allowed_domains` (java, php: `allowedDomains`; csharp, go: `AllowedDomains`) and `blocked_domains` (java, php: `blockedDomains`; csharp, go: `BlockedDomains`) lists on the web tools of the agent the session runs also apply to every other agent. Each agent picks them up at its next turn. The session must be `idle`, and the update replaces the entire `tools` (csharp, go: `Tools`) array, so resend each entry that should remain.

**Request: tighten the writer's MCP tools.** A session tools update will not do this, because it leaves the other agents' enabled tools and permission policies as they were. Update the writer agent, update the lead that pinned the older writer version, and start a new session. An agent update is also a full replacement of `tools`.

Apply these rules in the writer's update:

- An MCP toolset enables every tool its server exposes. Set `default_config.enabled` to `false` and enable tools by name, so that tools the server adds later stay off.
- Drop any MCP server the writer does not use.
- If the writer reads MCP results or repository files, set `always_ask` on a tool that writes when its changes cannot be undone. Do the same when text in a tool result should not be enough to make it run.